# Troubleshooting: plugin marketplace settings that don't take effect in Claude Desktop on 3P

These entries cover a managed plugin marketplace, a `marketplace.json` catalog configured through `allowedPluginMarketplaces`. Several involve `"by_plugin"`, the `installationPreference` value that gives each plugin its own level.

**Start with Validate.** In Claude Desktop 20.3155.0 or later, open the entry in the in-app configuration window and click **Validate**. The app fetches the marketplace and installs nothing. It tells you why the marketplace can't load, which plugins it would leave out, and which plugin levels have no effect.

**The marketplace never appears on Windows devices.** Check where the value was written. It belongs in the same registry hive as the rest of the configuration, since user policy is ignored when machine policy is present. Confirm too that the array is encoded as a string, which both the Windows registry and a macOS profile need.

**A plugin vanished although nobody meant to hide it.** Check the spelling of its level. Claude Desktop hides a plugin whose level it can't read.

**A plugin ignores the level you gave it.** Check the spelling of its name. A misspelled name leaves the level without effect, and the plugin takes the level of `"*"`, the entry for unnamed plugins. **Validate** finds these names.

**A plugin set to `"not_available"` is still on some devices.** That level should hide the plugin and stop it from loading for users who already have it. Versions before 20.3155.0, however, ignore the whole `"by_plugin"` entry. They add nothing from the marketplace, and a device that already has the marketplace keeps all its plugins, including the `"not_available"` ones. Every device should be updated before `"by_plugin"` is set.